Before letting an agent tidy hundreds of stale cloud resources in parallel, a DevOps tool's developer asks what the helpers it invents may do. The delete tool has a permission policy, and she worries that a made-up helper could bypass it.

In Claude Managed Agents (beta), those helpers are inline agents: agents defined by a workflow, the program an agent writes to run many agents. An inline agent uses the model of the session agent, which is the agent the session runs. Its tools, MCP servers, and skills are a subset of the session agent's, so it gains nothing extra. It receives all of them, though the API doesn't guarantee that, and a design shouldn't depend on every helper having every tool.

The delete tool keeps its permission policy in the helper's hands. The helper's MCP servers use the credentials that the session resolves for them.